Half an afternoon went into generating signed credentials for a terminal flashcard tool before its author stopped to ask whether the Claude login needs them. The tool is registered as a public client.

It doesn't need them. When signing in with Claude, which is a Beta Service, a public client sends no client assertion. Of the client authentication parameters, it sends only `client_id`, so the signing code can be deleted.

Being a public client doesn't narrow the choice of request style either. The flashcard tool can make a standard authorization request, with its parameters in the query string for `https://auth.claude.com/oauth/authorize`. It can also make a pushed authorization request, sending the parameters in a request body to `https://auth.claude.com/v1/oauth/par` and putting the returned `request_uri` in the authorization URL.